# Worked Example: Reviewing a $25M Revolver Renewal with Claude and Claude for Excel

An analyst is renewing Acme Manufacturing's revolver. In Claude Cowork, her prompt spells out four tasks: pull three years of financials and peer spreads from S&P Global, flag policy breaches in the underwriting workbook, find assumptions that conflict with the statements, and write a brief giving cell references, what to change and why. She ends with "Show me the exceptions before I touch anything," so her review precedes any edit.

Claude compares the workbook and S&P Global connector data with policy:

| Ratio | FY25 | Policy | Result | Last review |
|---|---|---|---|---|
| Debt service coverage (DSCR) | 1.42x | 1.25x minimum | Pass | 1.68x |
| Funded debt/EBITDA | 3.1x | 3.5x ceiling | Pass | 2.4x |
| Fixed charge coverage (FCCR) | 1.18x | 1.20x minimum | Fail | n/a |
| Current ratio | 1.35x | 1.20x minimum | Pass | n/a |

Two exceptions emerge. `FCCR!D14` misses by 0.02x because of a new $840K annual equipment lease. `Assumptions!B22` projects 8% FY26E revenue growth, above the borrower's guidance of 4-6%.

She pastes the brief into the Claude for Excel sidebar. Clicking `FCCR!D14` there moves Excel to that cell, and she reads the formula and inputs before approving anything. Her request also asks for a covenant cushion view, a sensitivity analysis at +/- 5% revenue and +/- 100bp on the lease assumption.

Only after signing off on the base case does she ask Claude for Excel for the stress case:

```text
build me a downside scenario in a new tab — revenue down 10%, gross margin down 200bp, hold opex flat. show me where covenants break
```